**Catching misspellings while typing a Claude Code prompt**

Anyone with `aspell`, `hunspell` or `ispell` installed can have Claude Code flag spelling mistakes while a prompt is being written. Misspelled words get an underline in the prompt input during typing, based on the installed tool. The feature is optional and has existed since version 2.1.235, under the setting name `spellcheck`.